The detectability check for hill-climbing a Claude-powered app is a comparison of three numbers, made before the first round of changes. Hill-climbing here means repeatedly changing the app and re-running a fixed eval to move a score. The three numbers are the noise floor on the target metric, the headroom (the ceiling minus the baseline score), and the smallest improvement the team would act on. Read against the baseline run, they show whether the eval is able to register the win being sought.